**Q: Our attestation on `sso_enabled` just lapsed. Will Security posture in claude.ai now show it as Not attested?**

No. `sso_enabled` is an automatic control: a recommended setting that Security posture checks itself by comparing the current value with the recommended value. An attestation is a person's recorded statement about a control, and once none is in effect, an automatic control's result goes back to following its check. You get `passed` if the setting meets the recommended value and `failed` if it doesn't.

Not attested (`not_attested`) belongs to manual controls, such as `oauth_conditional_access`, where Anthropic cannot read the setting and a person has to decide the result. A manual control with no attestation in effect shows Not attested.